**Q: New to this. When I type `/launch-your-agent`, will I get hit with a wall of rules and forms? How does the interview go?**

The opening is meant to be light. Anthropic designed the launch-your-agent skill, which helps you build on Claude Managed Agents from Claude Code, to start with a couple of warm sentences, 2–3 archetype examples and an open question. There is no block of boundaries up front. Caveats and guardrails come up briefly at the moment they matter.

After your first answer, the skill lets you explain through one open follow-up before it offers suggestions, reshaping or menus. From there it takes one cluster of questions at a time. It uses AskUserQuestion menus for choices that can be enumerated, and it asks at most one open-ended question per turn.